**Can one API call adjust a workspace's limits for both Claude Opus 5.5 and batches? And is the change live right away?**

You need two calls, and the change isn't immediate. Each Set Workspace Rate Limits request sets or clears a workspace's overrides for one rate limit group:

```
POST /v1/organizations/workspaces/{workspace_id}/rate_limits/{rate_limit_id}
```

The `rate_limit_id` segment selects the group. Take it from the top-level `id` of the matching entry in the Rate Limits API organization endpoint's response. The `id` nested inside `group`, which starts with `rlg_`, is a different identifier and isn't the one to pass.

A change takes effect within about an hour, and the previous values keep limiting the workspace until then. The endpoint needs Admin API credentials and is not available on Claude Platform on AWS.